**Q: We'd like to manage our organization's plugins from a Python script. Which operations does the Anthropic SDK cover, and what comes back from each?**

The Anthropic Python SDK has five beta methods directly on `client.beta.organization.plugins`. Two use the collection path /v1/organizations/plugins: `create(**params)` sends a POST and `list(**params)` sends a GET. The other three address one plugin at /v1/organizations/plugins/{plugin_id}: `retrieve(plugin_id, **params)` is a GET, `update(plugin_id, **params)` is a POST, and `delete(plugin_id)` is a DELETE.

For return types, create, retrieve and update each give you a `BetaPlugin`. Listing gives `SyncPageCursor[BetaPlugin]`, and deleting gives `BetaDeletedPlugin`.

```python
plugins = client.beta.organization.plugins
plugin = plugins.update(plugin_id, **params)  # BetaPlugin
deleted = plugins.delete(plugin_id)           # BetaDeletedPlugin
```